**Dragging items into a Cowork project**

Drag and drop treats files and folders differently in a Cowork project, the collection of local folders, instructions and memory that Claude uses in each session. Individual files are copied into the project's first folder. Folders are mounted as additional project folders. A file or folder that is already inside one of the project's folders stays where it is, and it is neither copied nor mounted.